**A high-volume classifier on an always-thinking Claude model**

Consider a service that labels thousands of short support tickets with a Claude model whose thinking is always on. The developer wants each call cheap and quick and tries `thinking: {"type": "disabled"}`, which the Claude API refuses with a 400 `invalid_request_error`. Thinking can be minimized on such a model, though not switched off, and the control for that is the effort level: set `output_config.effort` to `low`. If the worry was only that thinking text would appear alongside the labels, nothing has to change, because such a model already leaves it out by default.